A platform engineer is packaging his firm's style rules for Claude and wonders whether written instructions can be paired with code that does the formatting and tests the result.

Skills are packages of instructions, executable code and resources, so code has a place in them. The SKILL.md of the applying-brand-guidelines example skill in anthropics/claude-cookbooks lists two scripts near its end, each with a one-line purpose:

```markdown
## Scripts

- `apply_brand.py`: Automatically applies brand formatting to documents
- `validate_brand.py`: Checks documents for brand compliance
```

The two jobs are separate. `apply_brand.py` is listed as the script that puts brand formatting onto a document automatically, and `validate_brand.py` is listed as the one that checks whether a document complies with the brand. The engineer can follow the same pattern by naming each script in his own SKILL.md beside a short statement of what it does.